**Q: My `--on-work` script echoes `$ANTHROPIC_WORK_SECRET` and it's blank. Isn't the `ant` poller supposed to export it?**

It isn't. With `ant beta:worker poll --on-work` in Claude Managed Agents (beta), the claimed work item is delivered as JSON on your script's standard input, and the per-session credential is its `secret` field. Your script extracts it and sets `ANTHROPIC_WORK_SECRET` for the sandbox of that session, and no other. Remove the echo as well, since the secret must never be logged. This version needs `jq` on the poller host:

```bash
#!/bin/bash
ANTHROPIC_WORK_SECRET="$(jq -r '.secret // empty')"
export ANTHROPIC_WORK_SECRET
exec docker run --rm \
  -e ANTHROPIC_SESSION_ID -e ANTHROPIC_WORK_ID \
  -e ANTHROPIC_ENVIRONMENT_ID -e ANTHROPIC_BASE_URL \
  -e ANTHROPIC_WORK_SECRET \
  your-image
```